The uploader, the upload time, and the destination project of a deleted project document can still be recovered through the Claude Compliance API, although the activity record holding those details leaves out the document's name. If metadata is all you need once the document endpoints return 404, retrieve the document's `claude_project_document_uploaded` activity record.